**Q: I mostly run Claude Code on my own machine, logged in with my claude.ai account. Is there a way to get Anthropic to delete its copies of those sessions?**

There is. On claude.ai, search **Settings** for **Delete sessions stored by Anthropic**, then select **Delete**. This asks Anthropic to delete its copies of the sessions that you ran on your computer with your claude.ai account.

Be aware of a side effect: selecting **Delete** can also remove your Remote Control sessions from claude.ai/code. Remote Control sessions execute on your machine while the transcript is synced across devices through Anthropic's servers. If any of them remain at claude.ai/code or in your archived sessions afterward, delete them the same way you delete cloud sessions.